**I'm writing a cheat sheet of Claude API features for my team. What goes in the "storage" and "ZDR" columns for message threads?**

For storage, write "memory only." The API holds a message thread (a conversation kept on the server so that each turn sends only new messages, in beta under `message-threads-2026-08-12`) in memory, encrypts it under a server-managed key, and never writes it to durable storage. It deletes the thread no more than 1 hour after its last use.

For zero data retention (ZDR), write "not eligible." The in-memory design doesn't change that status. A footnote is worth adding: using message threads does not affect your use of other features that are ZDR eligible.